Before handing a refactoring job to Claude Code, a data engineer called Marcus wants proof that Claude picked up the team's `AGENTS.md`, the file holding the repository's project instructions. He has been guessing from the style of its answers.

There is a direct check. Running `/memory` in the session lists the memory file locations, and Marcus looks for the path of his `AGENTS.md` in that list.

The version matters here. Before v2.1.280, neither `/memory` nor `/context` listed an `AGENTS.md` that Claude read directly, so a missing entry on those versions proves nothing. His colleague's laptop still runs such a version. There, the right test is to ask Claude what its project instructions say and compare the reply with the file.